**The wait a workflow adds**

A workflow on Claude Platform runs requests in an order the developer's code sets. When its second request can't start until the first one finishes, as with sorting a support ticket and then replying to it, customers wait longer than they would with a single request. The developer accepts that wait to get more accurate replies, and a test has to show that the workflow delivers them.